The Zoom Video SDK integrates with different UI technologies depending on the platform, according to the `video-sdk/linux` skill in the partner-built Zoom plugin for Claude. On Linux the options are Qt, GTK, SDL2 and OpenGL. For Windows/Mac the skill lists Win32/WinForms/WPF and Cocoa. Between the two Linux UI frameworks that it rates in its feature table, Qt integration is marked as recommended and GTK integration as supported.